The Local Falcon plugin, an MCP server for the Local Falcon AI Visibility and local SEO platform, comes with 37 tools according to its Claude marketplace listing. The listing groups their work into five areas: AI visibility tracking, geo-grid rank analysis, competitor intelligence, campaign management, and Google Business Profile monitoring. They are meant for monitoring and improving visibility in AI search and in local search.